**Q: I noticed a capability about CAPTCHAs while setting up custom roles for our Claude Enterprise org. If I turn it on, does Claude just start clicking through "I'm not a robot" boxes on its own?**

No, Claude asks the user for permission first. The capability is named "CAPTCHAs and other human checks," and it gives members the ability to let Claude try a CAPTCHA or another check that the user is human. It applies in two places: the built-in browser and Claude in Chrome, the browser extension that lets Claude browse and act on web pages for the user.

If a group shouldn't have this option, leave the capability off in all custom roles assigned to it. Custom roles affect only members whose role is set to "Custom."